**How do I group several `query()` calls from one Agent SDK session into one timeline? Someone on our team turned off `OTEL_METRICS_INCLUDE_SESSION_ID`, if that matters.**

It matters. Normally, Claude Agent SDK spans (tracing is in beta) carry a `session.id` attribute, and filtering on it in your backend lines up every `query()` call against the same session as one timeline. Claude Code leaves that attribute off when `OTEL_METRICS_INCLUDE_SESSION_ID` is set to a falsy value, which is your situation.

You may still have the ID elsewhere. On Claude Code v2.1.300 or later, the main session's spans include the session ID in `gen_ai.conversation.id` even with the variable off. Otherwise, remove the falsy setting to get `session.id` back.